To consolidate what they learned and connect it to their ongoing development, learners finishing Claude Academy's course "AI Fluency: Framework and Foundations" talk the material over with Claude. They get the AI Fluency Framework from https://ringling.libguides.com/ai/framework, upload a copy, and discuss both the framework and the course. This conversation is the final lesson's reflection component, and its title is "Discuss the AI Fluency Course with Claude".